**Q: Checking my understanding: if our clinic already has intake templates, the default question lists in `/legal-clinic:client-intake` are just a fallback?**

Right. Step 2 of the client-intake workflow in Anthropic's legal-clinic plugin (anthropics/claude-for-legal) tells Claude to use the clinic's own template for the practice area, taken from this file:

```
~/.claude/plugins/config/claude-for-legal/legal-clinic/CLAUDE.md
```

The default lists come into play only if no template is provided. There are four of them, for immigration, housing, family and consumer matters, since each practice area asks different questions. They share one feature: every default list ends with timeline urgency, such as pending hearings in immigration or answer deadlines in consumer matters.